**Send plugin for Claude: what can I make with it, and do I have to run hosting on Vercel or S3 myself?**

You don't have to manage that hosting, going by Send's listing in the Claude marketplace. The listing says you can bring PowerPoint (PPT) and PDF artifacts to life "without managing hosting on Netlify/Vercel/S3." Send publishes the HTML you create in Claude as a sharable link. As for what to make, the listing names docs, slides, proposals, presentations, visuals, explainers and diagrams as things you can craft. Netlify, Vercel and S3 are the three hosting services it mentions by name as ones you would not need to look after.